A vendor sells a report-writing product that customers deploy on different clouds. The architect wants tool arguments to appear as Claude writes them, but will adopt a feature only if it is out of beta everywhere the product runs.

Fine-grained tool streaming, which sends tool input without server-side buffering or JSON validation, has stable status on these platforms:

- Claude API
- Amazon Bedrock, including bedrock-runtime
- Claude Platform on AWS
- Claude Models on Google Cloud, both Anthropic managed and Google managed
- Microsoft Foundry

The feature is also eligible for zero data retention (ZDR), with restrictions applying to Covered Models.

To use it, the vendor sets `eager_input_streaming` to `true` on each user-defined tool that needs it, such as the one that receives the report body, and enables streaming on the request. The client accumulates the fragments and guards the parse, because the result might not be valid JSON.